An agent that fetches three pages on a self-hosted Claude Managed Agents server adds three model requests, and the inference provider bills the operator for them. The count grows by one request with each fetch. The tool behind these fetches is `web_fetch`, one of the two web tools alongside `web_search`, and it reads pages through the inference provider.